A print shop's order-intake bot runs on Claude Opus 4.8, and its maintainer wants a short list of things to search the code for before upgrading to Claude Fable 5.2. Three request features belong on it, the same three that Claude Opus 5 accepts:

- `thinking: {type: "disabled"}` turns thinking off. Claude Fable 5.2 returns a 400 error, so remove it and control spend with lower effort levels.
- Forced tool choice is `tool_choice` set to `any` or `tool`. Claude Fable 5.2 rejects both. Use `auto` with an explicit instruction and `strict: true` tools, or JSON outputs. In an organization with customer-managed encryption keys, use only `auto` plus the instruction and validate tool input yourself.
- `computer_20251124` is the earlier computer use tool. Claude Fable 5.2 returns a 400 error for it on every platform except Amazon Bedrock. Declare `computer_toolset_20260801` and update the agent loop.